A bioinformatics engineer writes her pipelines in the terminal with Claude Code and keeps switching to a browser to check Synapse file details. She wants those lookups available in the coding session itself.

The Synapse.org connector works in Claude Code, and the setup begins in Claude. She first connects Synapse.org there: she opens it in the connectors directory, connects it and authenticates with her Synapse.org account. Then she signs in to Claude Code with that same Claude account. If Claude Code is logged in under a different one, this command switches accounts:

```
/login
```

She then restarts Claude Code. Running `/mcp` afterward lets her check that the connector is listed in the claude.ai section.